Whether a tool's `run` function can trust the fields of its argument depends on how the tool was defined for `client.beta.messages.toolRunner`, the beta tool runner in the Claude TypeScript SDK. The tolerant parser may accept an input whose required field is absent or has the wrong type. A JSON Schema tool made with `betaTool()` gets no runtime check, which leaves validation to `run` itself. For automatic checking ahead of `run`, define the tool with a Zod schema through `betaZodTool`.

```typescript
const lookupStock = betaZodTool({
  name: "lookup_stock",
  description: "Get the stock count for an item",
  inputSchema: z.object({ item: z.string() }),
  run: async ({ item }) => `12 units of ${item}`,
});
```